**Why Claude used a Needs approval Gmail tool without asking**

A Gmail connector tool marked **Needs approval** can still run with no prompt in one permission mode, where Claude asks only when an automated check flags the action as risky. The check isn't a guarantee, since some risky actions can slip past it. That mode is **Auto**, and **Manual** is the alternative for approving each change. In Cowork, choosing **Skip all approvals** means losing even the automated check.